**Q: To connect two concepts in a Playground plugin concept map, I drag a line out of one and drop it on the other, right? Also, where do the descriptions show up?**

Connecting is done with two clicks, not with a drag. The concept-map template of the playground skill (anthropics/claude-plugins-official) has the user click node A and then click node B. The playground draws an arrow between them with the relationship type that is selected, such as calls or depends on. Dragging on the canvas is for moving a node to a new position. Descriptions appear in tooltips: on hover, the playground positions a div absolutely over the canvas, and that div shows the description text.